A live-chat shopping helper wants quicker replies from its new model, Claude Fable 5.2. When a call fails, its retry code copies the request body and resends it to Claude Opus 4.8. Once the team adds the speed setting, those retries start returning errors.

The setting is fast mode. Claude Fable 5.2 (`claude-fable-5-2`) supports it in Messages API requests, and it is opt-in: a request with `speed: "fast"` can run in fast mode and is then charged at fast mode prices. What to send depends on the platform. Requests without that setting need no change, and a team that doesn't want fast mode should remove `speed`.

Claude Opus 4.8 has no fast mode, and a request to it with `speed: "fast"` returns an error. The retry code must drop `speed` from the copied body before sending anything to `claude-opus-4-8`.